Windsor.ai for Social Media, a connector in the Claude marketplace, supports several changes on Facebook Pages. It can publish text, link, photo, video and Reel posts, and upload images. It can schedule posts up to 29 days ahead, and list or cancel scheduled posts. It can also edit or delete posts and reply to Messenger messages. Its listing says Claude asks for confirmation of each change before it runs.